**curl vs. SDK for a federated admin job**

*Moving a script from the Anthropic SDK to plain curl. Can I send my identity JWT straight to the Admin API?*

Not directly. With curl, the exchange becomes your job: trade the JWT for a short-lived `org:admin` bearer token, using the same token exchange as any other Workload Identity Federation workload, and send that token in the `authorization: Bearer` header.

The SDK was doing this for you, and the `ant` CLI does it too. Those clients exchange the identity token on the first request. Before the resulting access token expires, they read the identity token again and repeat the exchange. A workload built on either one never performs the exchange itself, so that handling is what you give up by moving to curl.